**We just finished installing an MCP tunnel for Claude Enterprise and setup ran without complaint. Does that confirm the tunnel domain we entered is right?**

It doesn't. The setup component records the tunnel domain and the tunnel ID during its first run, but it can't verify the domain, so a clean run tells you nothing about whether you entered the right one. To confirm the values, have an Owner (Owner or Primary Owner) open the tunnel's page from **Organization settings > Tunnels** in claude.ai and read them there. Compare those with `tunnel.domain` and `tunnel.id` on Helm, or `TUNNEL_DOMAIN` and `TUNNEL_ID` on Docker Compose. Because setup has already stored what it saw the first time, a mismatch is fixed through the ordered correction steps for a wrong domain or ID.